**Worked example: exploring a CSV file with Claude's custom visuals**

Priya has a CSV of sales figures and opens a chat in Claude on the web. Custom visuals, the inline charts and diagrams that Claude generates, are in beta and available to all users on web and desktop.

She uploads the file and asks, "What does the data show?" Claude responds with an interactive chart rendered inside its answer.

Priya expands the chart to full screen to read it more easily. Where a visual includes buttons or sliders, she can click and adjust them.

One quarter looks unusual, so she clicks inside the visual. In chat, that click sends Claude a follow-up prompt, in this case "drill into Q3." Had she been working in a Cowork session, she would have typed the question herself, because click-to-follow-up is not yet available in Cowork.

The yearly view hides too much detail. Priya types, "make the chart show monthly instead of yearly." Claude can update or rebuild a visual as the conversation continues, and a change is requested the same way as a revision to text.

She then tells Claude, "make all my visualizations pink." Claude will remember that preference.

Finally she asks, "Help me decide between two different options," describing two plans for next year. Claude outputs a side-by-side comparison. When a colleague suggests another plan, Priya writes, "add a third option to the comparison," and Claude revises the visual in the same conversation.